# Briefing: Recording, Share and Caption Status Events in the Zoom Video SDK for Web

**Scope.** This briefing covers events that tell a Zoom Video SDK for Web application that a session feature has changed state, as documented in the events reference of the Zoom plugin for Claude.

**Cloud recording.** `recording-change` fires when cloud recording state changes and passes `{ state: RecordingStatus }`. Three statuses are listed.

| Status | Meaning |
|---|---|
| `Recording` | Recording in progress |
| `Paused` | Recording paused |
| `Stopped` | Recording stopped |

**Individual recording.** Consent for individual recording has a separate event, `individual-recording-change`. Its `state` accepts any `RecordingStatus` and three further values: `'Ask'`, `'Accept'` and `'Decline'`. A `userId` may accompany the state but is not guaranteed.

**Screen sharing.** `share-audio-change` also uses a field called `state`, limited to the lowercase strings `'on'` and `'off'`, and fires when share audio state changes. A change to the share privilege fires `share-privilege-change`, which carries `privilege` of type `SharePrivilege` instead of a `state`.

**Captions.** `caption-status` fires when caption status changes and has no `state` field. It describes the situation through one required boolean and four optional fields.

```typescript
client.on('caption-status', (payload: {
  autoCaption: boolean;
  language?: string;
  lang?: number;
  sessionLanguage?: string;
  translationStarted?: boolean;
}) => {});
```

Note that `language` and `sessionLanguage` are strings while `lang` is a number.